**Need both a proxy and a non-default API host for the Claude API in Python. Minimal example?**

Set the two options in different places when you construct the `Anthropic` client from the Anthropic Python SDK. The host is the client's own `base_url` argument. The proxy belongs to a `DefaultHttpxClient`, which you import from `anthropic` and pass as `http_client`:

```python
from anthropic import Anthropic, DefaultHttpxClient

client = Anthropic(
    base_url="http://my.test.server.example.com:8083",
    http_client=DefaultHttpxClient(proxy="http://my.test.proxy.example.com"),
)
```

Swap in your own server and proxy addresses. `DefaultHttpxClient` is used here in place of a raw `httpx2.Client` because it retains the timeouts and connection limits that the SDK applies by default.